**When is it worth retrying an Azure link in Anthropic's Verification Portal after access is verified? I'm writing a runbook and want to cover "Claude usage in this subscription is already linked somewhere else" and "This subscription couldn't be linked".**

Only the first of those gets a retry, and only one.

* **"Claude usage in this subscription is already linked somewhere else":** link the subscription once more. If the same message comes back, contact your account team.
* **"This subscription couldn't be linked":** contact your account team and give them the subscription ID.

Put two notes at the top of the runbook. If your own customers use Claude through your product, don't link again at all; contact the account team. Also leave the setup in Azure as it is, because access was already verified.